Claude Code, as Anthropic's guide "The AI investment firm" describes its use at investment firms, runs under the firm's controls. Developers and quants (quantitative staff) work in it with three things in place: per-user attribution, sandboxing, and a shared library of approved skills. The guide adds that the tool's users are widening, since analysts, operators, and support staff are starting to work in Claude Code as well.